**We use Perforce. How do I keep Claude Code from writing over read-only files before they've been opened for edit?**

Set the environment variable `CLAUDE_CODE_PERFORCE_MODE` to `1`. With that value, three of Claude Code's built-in tools change their behavior in a Perforce workspace: Edit, Write, and NotebookEdit. They refuse to change a read-only file, and the refusal tells Claude to run `p4 edit` first. The purpose of the variable is to keep those three tools from overwriting read-only files.